A script that tags product photos' captions for a furniture shop runs overnight against Claude Platform on AWS. Its author minted a temporary key and asked for eight hours, but the key stopped working after roughly one.

He was using a short-term API key, the alternative to SigV4 request signing that is minted with a token-generator package and passed as `api_key` on the client. Its lifetime is whichever of three limits is shortest: the duration requested, the expiry of the underlying AWS credential, and 12 hours.

In his case the credential used for minting had about an hour left, so the key inherited that hour. Minting from a credential that outlasts the job would give him the full eight hours. Requesting 24 hours would never yield more than 12, so a longer job needs a freshly minted key partway through.